Claude Opus 5.6 (`claude-opus-5-6`) is a Covered Model and requires 30-day data retention. The exception is an organization that is eligible to use it with zero data retention, abbreviated ZDR. On the Claude API, a request that doesn't satisfy this requirement returns a 400 error, so retention is one of the things to check before migrating Messages API code to the model.